`sandbox_egress_restricted` is an error code that Get Tunnel, the deprecated Anthropic Admin API endpoint `GET /v1/organizations/tunnels/{tunnel_id}`, can return. It comes with HTTP status 403, and the code appears as the value of `error.details.error_code` in the response body. It is not the only possible failure, since this endpoint, like any method, can also return the general HTTP errors of the Claude API.